After running `npm audit` for an agent, a client sends the output back, and the model keeps drawing on the same token allowance it had before the tool call:

```json
{
  "role": "user",
  "content": [
    { "type": "tool_result", "tool_use_id": "toolu_01", "content": "<npm audit output>" }
  ]
}
```

Appending a block such as `{ "type": "text", "text": "Also check the Dockerfile." }` to that content leaves the outcome unchanged. The client is resolving tool calls that belong to the turn in progress, so the Claude API's task budget (beta, header `task-budgets-2026-03-13`) continues rather than starting over.